Over the summer break, a school-timetable planner sends Claude no traffic. Someone disables the company's encryption key in July, and no alert comes.

Encryption key events from organization webhooks (beta, Claude API) have known gaps:

- If no request uses the customer-managed key, `external_key.failed` might not arrive, because Anthropic sees a refusal only when a request uses the key. This is the planner's case.
- If no request uses the key within about a day of the last refusal, `external_key.recovered` might not arrive, because Anthropic stops waiting for a success.
- If the key management service has an outage or times out, both events might be missed, since an outage isn't a refusal.
- If keys at several organizations start failing at about the same time, both events and the emails might be missed, because the cause might be Anthropic or a cloud provider.

Alerting on the `cmek_key` Messages API errors adds a second signal.